# Decision guide: which raw-response lines change in the `anthropic` Python 1.x upgrade?

A search for `.parse()`, `.text` or `.content` in a Python project turns up many lines, and only some of them need edits when `anthropic` goes from 0.x to 1.x. Four questions sort them.

**Does the value come from a `.with_raw_response.` call?** Trace it back through variables, function return values and test fixtures. If it cannot be shown to originate there, leave it alone, since `.parse()` and `.text` on unrelated objects are outside this change. Code built on `.with_streaming_response` also stays as written.

**Is the client sync or async?** Look at the client that the accessor hangs off. `AsyncAnthropic` and the other `Async*` platform clients produce an `AsyncAPIResponse`; a sync client produces an `APIResponse`. An `await` on the `.with_raw_response...(...)` call is also evidence of an async client. The enclosing function alone does not settle the question, so an `async def` around the line is no reason to add `await`.

**Does the line go through `r.http_response`?** In 0.x, `r.http_response.json()` and `r.http_response.iter_bytes()` were the only route to JSON and iterators. That route still works in 1.x and needs no rewrite. New code can call `r.json()`, `r.iter_bytes()`, `r.iter_text()` and `r.iter_lines()` directly on the response; the async forms are `await r.json()` and `async for chunk in r.iter_bytes():`.

**Is it already awaited?** On an async raw response, a body read such as `await r.parse()` takes exactly one `await`. Check before adding another, because double-awaiting is a mistake to avoid during these edits.